**Q: I parse the first event of a raw Claude API stream and read `id` off the payload, but nothing is there. Where's the `msg_...` value?**

You have the right event and the wrong depth. In the raw Server-Sent Events (SSE) stream that HTTP clients receive without an SDK, `message_start` fires once at the beginning and contains the message metadata. That metadata is wrapped in a `message` object:

```
event: message_start
data: {"type":"message_start","message":{"id":"msg_...","type":"message",...}}
```

Read `message.id` from the parsed `data:` line. Notice that the payload has two `type` fields as well. The outer one, `message_start`, names the event, while the inner one, `message`, belongs to the nested object that holds the ID.